**Q: How do agencies usually get Claude for Government audit events into their SIEM? And if our job dies for a couple of months, can we just backfill?**

Most deployments run a small scheduled worker against the Claude for Government Compliance API. It polls on a fixed interval, sends each event to the SIEM's HTTP ingest endpoint, and saves a time watermark, meaning a stored timestamp that tells the next run where to resume. A two-month outage can't be fully backfilled. The API serves only the most recent 30 days of activity, so a worker that falls more than 30 days behind cannot recover the gap. Restart a stalled worker before it crosses that line.